AWS Startup Advisor is a plugin that appears in the Claude marketplace on claude.com. Its listing sums up the plugin in one sentence: "AWS Startup Advisor puts an AWS Startups Solutions Architect in your coding assistant." The advice therefore comes inside the tool where a developer already writes code. The same listing says that the plugin handles architecture recommendations, migrations, incident investigation and questions about AWS Activate credits.